A novelist's writing app lets Claude tighten chapters directly on disk. During testing, one unwanted rewrite replaces a favorite paragraph, and the developer has no earlier copy to restore.

The app uses the Claude API's text editor tool (`str_replace_based_edit_tool`), where Claude requests file operations and the application carries them out locally. Since the application does the writing, it is also the place to prepare for recovery. An implementation should create backups before making changes, and it should always do so before allowing edits to important files such as a manuscript.

Backup functionality fits naturally among the helper functions that read, write and modify files. In the writing app, the code that handles `str_replace` or `insert` would save a copy of the file at `path` first and apply the requested change second. A mistaken edit can then be undone by restoring that copy.